An image shared during a session is handled according to where the session ran. In Anthropic's Compliance API, a remote (cloud) transcript omits non-text blocks. A local transcript, from a user's machine, marks each image, PDF, or other binary or structured block with a stand-in `text` block such as `[image content not shown]`, flagged with `truncated` set to `true`. Either way, tool-call inputs and outputs are where file names show up, and the content of generated artifacts sits inside tool-call inputs.